With legal accuracy as the bar, a model's reputation was not a sufficient basis for choosing it for patent work. Real patent tasks with known answers served as the test, and experienced practitioners graded the results. This was how Solve Intelligence evaluated candidate models, Claude among them, drawing on a team of which more than a third are registered patent attorneys and professionals. According to Anthropic's case study, the same tests still apply to each new model.